**Five misconceptions about setup and change tracking in the Claude Tag API**

The Claude Tag API is a beta for Claude Enterprise organizations (header `experimental-claude-tag-2026-10-21`) that manages Claude Tag settings for Slack channels and workspaces. A channel or workspace counts as set up once Claude Tag holds a settings record for it.

**"Channels appear only if my code sets them up."** There are three routes. A person can set a channel up in claude.ai. Claude's first use in a channel sets it up, which usually happens when someone adds Claude to it in Slack. The third route is the Set Up Slack Channel endpoint, which needs Slack's own workspace and channel IDs.

**"Setting up a channel twice is an error."** The request returns the existing channel with status `200`, which is also the status of a first setup.

**"A repeated setup resets the channel."** Only the settings in your request are applied. Every other setting keeps its value.

**"There is an endpoint for creating and deleting workspaces."** No endpoint removes a workspace. For a workspace that you own but that isn't set up, one API call has a setup effect: your first Set Up Slack Channel request for a channel in it. Claude's first use in the workspace does the same.

**"`updated_at` catches every change to a channel."** Two changes can leave it as it was. Attaching or detaching a Claude Tag Bundle doesn't move the timestamp by itself, so track attachments by checking where the Bundle is attached. The timestamp also might not move when a person changes the reply mode of a channel shared across workspaces of an Enterprise Grid.